"OAuth app" is the Claude Platform OAuth (beta) term for the registration that identifies your product to `auth.claude.com`. It lives in your Claude organization, which is your company's organization account with Anthropic. Five things belong to it: a client ID, a name, a logo, a homepage, and redirect URIs. The client ID is what you send as `client_id` to the pushed authorization request, token, and revocation endpoints.